**Catching a proxy that rewrites requests**

A proxy or retry layer sitting in front of a commerce agent can rewrite requests, and there is only one place where that problem becomes visible: the usage figures from a real conversation in the deployed environment. The procedure is to hold a single three-turn conversation and inspect the usage of turns two and three. This is the deployment verification step given by the commerce-prompt-caching skill in the anthropics/commerce-agents repository.